**Can one template serve both my "risk accepted" and "marked Failed" alerts?**

*Trying to keep our Security posture rule set small.*

Yes. Anthropic's two sample rules on Compliance API Activity Feed activities differ only in the `status` value:

```sql
type == "org_security_control_attestation_updated"
AND status == "accepted_risk"
AND actor.type != "system_actor"
```

```sql
type == "org_security_control_attestation_updated"
AND status == "control_failed"
AND actor.type != "system_actor"
```

Their purposes differ. The first fires when someone accepts the risk of not meeting a security control, so that a second person can review the decision. The second fires when someone attests to a control as Failed, so that someone follows up on it. Keep the `system_actor` exclusion in both, since automatic changes keep the `status`.